Switching clouds does not lift the deprecation on thinking budgets for the two 4.6 models. Whether Claude Sonnet 4.6 or Claude Opus 4.6 is reached through Microsoft Foundry hosted on Anthropic, Claude Models on Google Cloud (Google managed or Anthropic managed), Claude Platform on AWS, or Amazon Bedrock (bedrock-runtime), the Messages API status reads deprecated. What is deprecated is extended thinking, the `budget_tokens` setting with `thinking.type: "enabled"`. On those same five platforms it remains available for Claude Opus 4.5 and Claude Haiku 4.5.